**Checking that your own client allowed a call (Managed Agents, Python)**

To know that a person really approved something, rely on what your client recorded and not on a result in the event history. Under async tools in Claude Managed Agents, the agent's scripts can answer custom tool calls when they can use a credential the API accepts for that. A call ID cannot identify the sender, and anything that landed ahead of your answer came from elsewhere. This Python check uses a set of IDs that the client allowed instead of trusting a `user.custom_tool_result`:

```python
if call.evaluated_permission == "ask" and call.id not in approved:
    raise PermissionError("this client didn't approve the call")
```